**Review notes on a draft internal summary of Claude's HIPAA configurations**

An administrator drafted four sentences about Claude Enterprise and the Business Associate Agreement (BAA) with Anthropic. Each needs a correction.

*Draft: "Claude is HIPAA-ready, so Anthropic handles our compliance."*
The label says less than that. A HIPAA-ready product is configured to support the organization's HIPAA obligations under the BAA, and the organization itself remains responsible for compliance.

*Draft: "The unified HIPAA configuration means everyone moves to unified Claude."*
These are separate things with similar names. Unified Claude merges chat and Cowork into a single product experience. The unified HIPAA configuration is an organization setting, and it can be in place while unified Claude stays off.

*Draft: "We enabled HIPAA, so Claude Code and Cowork are covered."*
That depends on which of three configurations the organization has: chat only, Claude Code and Cowork (local mode), or unified. Chat only covers chat. It leaves Claude Code (local mode) uncovered unless the organization has zero data retention (ZDR) for Claude Code. Cowork (local mode), Claude Code cloud sessions, cloud scheduled tasks, Remote Control, and Cowork in the cloud are also uncovered there, and unified Claude is not available.

*Draft: "The local mode configuration lets us use Claude Code on the web."*
It does not. The Claude Code and Cowork (local mode) configuration covers chat, Claude Code in the terminal and Claude Desktop's Code tab, and Cowork in Claude Desktop. Cloud sessions, unified Claude, cloud scheduled tasks, Remote Control, and Cowork in the cloud are unavailable under it. The unified configuration can cover the first four once an Owner turns them on, while Cowork in the cloud remains unavailable.